Waiting for Claude's entire response is optional in C#. An application that wants to act on output as it comes in can receive the response as a stream of chunks, exposed by the Anthropic C# SDK as an `IAsyncEnumerable`. The request is still described by a `MessageCreateParams`, named `parameters` here:

```csharp
await foreach (var message in client.Messages.CreateStreaming(parameters))
{
    Console.WriteLine(message);
}
```

The Claude API method behind this loop is `CreateStreaming` on `client.Messages`.